A changelog-summary tool runs on one machine with Docker Compose, and its owner wants agent traffic limited to GitHub's API through a proxy.

For self-hosted Claude Managed Agents, that proxy is the egress gateway, which is off by default. From the directory that holds `docker-compose.yml`, add two lines to `.env` and start the stack:

```bash
echo 'CMA_EGRESS__ALLOWED_HOSTNAMES=api.github.com' >> .env
echo 'COMPOSE_FILE=docker-compose.yml:docker-compose.egress.yml' >> .env
docker compose up --build -d
```

The first line lists the hosts that the gateway connects to, separated by commas. The second loads the gateway's Compose file, and any other Compose file in use goes on that line too. A `COMPOSE_FILE` variable in the shell overrides the one in `.env`, so unset it. Leave `compose.config.yaml` without an `egress` section, because the gateway's file sets the server's other `egress` settings.